**WebFetch with the HIPAA configuration applied**

WebFetch, a Claude Code tool, is off when a Claude Enterprise organization has the HIPAA configuration applied, whether that is the unified configuration or the earlier one. In the terminal, developers see the tool as unavailable, while web search still works. Under the unified HIPAA configuration, where an Owner can turn cloud sessions on, WebFetch is off in those cloud sessions too.